**Q: Latency audit flagged our advisor tool calls as slow and token-hungry. Any knob for that on the Claude API?**

A: Yes: `max_tokens` on the advisor tool, added June 2, 2026. It capped how much the advisor model could output on each call. You set it on the advisor tool's own definition in the request's tools list, at the path `tools[].max_tokens`.

The cap applied per call, and it reduced both latency and output token cost. Anthropic described it as a fit for workloads that don't need full-length advisor responses, so first decide whether your tasks depend on long advice. If short guidance is enough, the cap addresses both items from your audit.